**I need a realistic mock of a Claude Messages API reply for my unit tests. Besides the text, which metadata should the fixture include, and what do plausible values look like?**

Next to `content`, include `model`, `id`, `stop_reason`, `stop_sequence`, `stop_details` and `usage`. This fixture uses the values from the Claude Platform quickstart's sample, with the text shortened:

```json
{
  "model": "claude-opus-5-6",
  "id": "msg_013mHbppMPd2PrVJzGMZPt2D",
  "type": "message",
  "role": "assistant",
  "content": [{"type": "text", "text": "Here are some effective search strategies..."}],
  "stop_reason": "end_turn",
  "stop_sequence": null,
  "stop_details": null,
  "usage": {"input_tokens": 21, "output_tokens": 305}
}
```

In that sample, `stop_reason` is `"end_turn"`, while `stop_sequence` and `stop_details` are present but `null`, so test that your code accepts nulls there. The token counts are nested inside `usage`: 21 for `input_tokens` and 305 for `output_tokens`.